**After the three EFS features go `active`**

*Good news: `storage`, `cmek` and `human_review_exemption` are all `active` for our customer who applied to Anthropic for Enterprise Frontier Safeguards. Can I shut off the status job now, and what's left to do?*

Leave the job running. You may use Enterprise Frontier Safeguards (EFS) for this customer only while those three features on their user profile remain `active`, so keep checking them. Two steps remain. First set up the customer's bucket and key. Then begin sending their Claude API requests with the user profile ID in the `anthropic-user-profile-id` header; a customer who holds their own bucket is served through their linked workspace. When EFS needs to end for the customer, you end it by moving the traffic.